Zero lines of output from this Python loop would not show that the Bundle, a named set of access, is unattached:

```python
client = anthropic.Anthropic()

targets = client.beta.organization.claude_tag.bundles.targets.list(
    "capp_011CZkZjLP1cWxj5EtMmdgbq"
)

for target in targets:
    print(f"{target.id}: {target.type}")
```

The Bundle could still be attached to the organization-wide Slack defaults or through a rule that attaches it to channels by name. Neither counts as a target in the Claude Tag API, the beta for Claude Enterprise organizations only, so check claude.ai before concluding that the Bundle has few attachments.